**One function for default and role-based replies**

Some requests to Claude on Amazon Bedrock need its default behavior, and others need a role set by a system prompt. A single Python helper can serve both if the role argument defaults to `None` and is attached to the request only when present. That helper is `chat`:

```python
def chat(messages, system=None):
    params = {"modelId": model_id, "messages": messages}
    if system:
        params["system"] = [{"text": system}]
    response = client.converse(**params)
    return response["output"]["message"]["content"][0]["text"]
```

Calling `chat(messages)` gets Claude's default self, while `chat(messages, system=system_prompt)` gets the role described in `system_prompt`.